**If I turn off Allow direct messages in Claude Tag, only the unsigned-in folks lose DMs, right?**

No, everyone loses them. Turning off **Allow direct messages** does stop Claude from answering one-to-one Slack DMs from members without a Claude account on your organization's bill, including members who have already started. But members who have connected a Claude account can't DM Claude either. The toggle also covers group DMs, so with it off Claude is reachable only in channels.

To change it, go to `claude.ai/admin-settings/claude-tag`, select **Edit** on the **Direct messages** row, and flip the toggle in the dialog. You must be an Owner of your Claude organization, and the change saves as soon as you flip it.